Statement of Compliance is the first entry in the prescribed table of contents for the generated trial protocol, and that table of contents follows the title page. Its structure is not to be reworded: it is taken exactly from the template and reproduced verbatim, a requirement flagged as critical. The rule comes from Step 2, Clinical Protocol Foundation, a subskill of the clinical-trial-protocol skill for Claude Code that Anthropic publishes in its anthropics/healthcare repository.